If the figures in a file or connected tool change after a deck is made, the slide keeps showing the earlier values until you ask Claude for an update. That's because a chart reflects the data from the moment Claude built it. To get such a chart in Claude Slides, describe the data you want shown or name where it's kept, and Claude draws it on the slide.